**Worked example: planning WebP conversion in Claude Code**

A developer wants uploaded images converted to WebP and has not yet decided where the conversion belongs. She uses Claude Code's plan mode, in which Claude investigates without editing files.

**1. Switch modes.** She presses Shift + Tab, which cycles through modes, and keeps pressing until the status bar reads "plan mode on".

**2. Describe the goal and the open questions.** Her prompt is:

```
I need to add WebP conversion to our image upload pipeline. Figure out where in the pipeline it should happen, whether we need new dependencies, and how to approach it.
```

Claude Code reads the relevant files, runs some web searches, and comes back with a plan of action.

**3. Check the plan against her criteria.** Suppose she agrees with most of it but wants the conversion placed at a different point in the pipeline. She asks Claude to revise that specific area. No code exists yet, which makes this the best moment in the whole task to change direction.

**4. Approve.** When the revised plan looks good, she selects "approve", and Claude starts working through the plan's list items.

**5. Let the permission mode set the pace.** How Claude Code proceeds from here depends on the permission mode. Claude can ask her at each step, it can auto-accept file edits, or it can run in auto mode, where a background safety check screens most actions. That check covers most actions and not every one of them.